**Q: I pushed new commits, and I also want Claude to look at a different folder now. I assume I have to remove the repo from my Claude project and add it again?**

No, two icons on the repository in your Claude project handle both changes. The "Sync" icon brings the project's GitHub content up to the most up-to-date version of your codebase, so use it after pushing commits. Syncing updates all of the files and folders that you previously selected.

The "Configure files" icon is for the second change: it modifies which files and folders Claude analyzes. Open it to include the new folder or to drop ones that you no longer need. In short, "Sync" refreshes the contents and "Configure files" changes the selection.